**Q: Number keys stopped working for me in Claude Code's theme picker. Same in the output style picker. Is my keyboard setup broken?**

Your keyboard is fine. Claude Code 2.1.286 (September 30, 2026) reworked both pickers, and number keys no longer picked a theme or a style after that release.

The theme picker became a scrolling list that fit your terminal instead of pushing the preview off screen. The output style picker began opening on your current style instead of Default, with each style's description on the line under its name. Move through the list to the entry you want instead of typing its number.